If a search on the Claude API fails with an error, such as `too_many_requests` (rate limit exceeded) or `unavailable` (an internal error), no search charge applies to it. For counting purposes the unit of the web search tool is the search itself: each one is a single use, however long or short its list of results turns out to be.